A tutor drafting a worksheet for a struggling history student has crowded one question with an organizer, a sentence starter and an annotation prompt, plus a vocabulary box at the top of the page. He wonders whether that is too much. The social studies reference of Anthropic's `k12-lesson-differentiation` skill caps embedded scaffolds at 1–2 per task and says not to exceed it. Embedded scaffolds are those printed directly on the task, such as an organizer, sentence support or annotation prompt, so his three exceed the cap. Header-level features, like a vocabulary box or sentence supports at the top of the worksheet, do not count. Teacher-side tools, such as tiered texts available on request and conferring prompts, do not count either. His vocabulary box can stay, but at least one embedded support must go.